Sixteen rows appear in the test matrix for a knitting-pattern converter, one per model that is supposed to work with the app's "ask a smarter model for a plan" step on Claude Models on Google Cloud (Anthropic managed). The developer typed the rows by hand and wants a number to check them against.

That step relies on the advisor tool, which lets a faster executor model consult a higher-intelligence advisor model mid-generation. On this platform it is in beta through the Messages API and lists 18 models, so two rows are missing. Counting by family finds them:

- Claude Fable (three): 5.2, 5.1, 5
- Claude Mythos (three): 5.2, 5.1, 5
- Claude Opus (six): 5.6, 5.5, 5, 4.8, 4.7, 4.6
- Claude Sonnet (four): 5.6, 5.5, 5, 4.6
- Claude Haiku (two): 5.5, 4.5